`discover: false` in an `mcp_servers` entry tells the Claude Office add-ins (Excel, PowerPoint, Word, Outlook) on a third-party platform to connect to that remote MCP server as soon as the add-in loads. The connection uses only the `headers` set in the entry, and users see no "Connect" button. If the connection fails, the "Connectors" menu shows "Connection failed" and a retry button.

```json
{ "url": "https://docs.example.com/mcp", "label": "Public docs", "discover": false }
```